An analyst preparing a summary of how her company adopted Claude writes that usage reporting "was off until an admin enabled it", because the earlier value in the log is empty. That reading is unsafe. The log is the Compliance API feed at `GET /v1/compliance/activities`, and the entry sits in the `updates` array of a `ClaudeOrganizationSettingsUpdated` activity:

```json
{
  "type": "smart_reports_enabled",
  "previous_value": null,
  "current_value": true
}
```

The type `smart_reports_enabled` records a change to the setting that turns on Smart Reports, which are reports on how the organization uses Claude. Its values are booleans or null. A null `previous_value` means that the setting had not been set for the organization, so the plan default applied. Only an explicit `false` shows that it was off, and her summary should describe the earlier state as "not set, plan default".